Hours saved every day, and then spent on higher-impact work, is the result that customers of one meeting intelligence platform reported in an Anthropic case study. The platform's co-founder, Kevin Jacyna, named two things the product gives those customers: time returned for high-leverage tasks, and reassurance that whatever was said on a call can be looked up and referenced easily. The platform, which is built on Claude, is Circleback.